**Reviewing and rejecting a Claude Code plan in VS Code**

After February 18, 2026, a VS Code user who rejected one of Claude's plans kept seeing it on screen while Claude had the chance to revise. Comments could not be added until the plan reached the point of being ready for review, and the display refreshed by itself during Claude's iterations. These behaviors came with Claude Code version 2.1.47 as improvements to the VS Code plan preview.